A red light on the status board says a parking operator's support bot is down, yet drivers are getting answers. The probe marks a call healthy only if the response names the vendor's API version and reports server processing time, and it began failing the day the OpenAI Python SDK client was redirected to `claude-haiku-5-5` at `https://api.anthropic.com/v1/`.

Both checks depend on headers that are absent here. Anthropic's OpenAI SDK compatibility layer, which lets official OpenAI SDKs call the Claude API, returns neither `openai-version` nor `openai-processing-ms`. The probe should stop requiring them. It can test the fully supported `choices[0].message.content` field for a reply and time the call with its own clock:

```python
import time

start = time.monotonic()
response = client.chat.completions.create(  # client: OpenAI client for the Claude API
    model="claude-haiku-5-5",
    messages=[{"role": "user", "content": "ping"}],
)
elapsed = time.monotonic() - start
```

The layer is intended mainly for testing, not as a long-term production setup.